A school-timetable builder was designed on the belief that swapping its system prompt midway costs one expensive request and nothing worse. After a move to another Claude model, the same swap sometimes fails outright with HTTP 400.

Some Claude models run the prefix check. On those models, a request that edits the system prompt or `tools` can be rejected with a 400 error, where the developer expected only a prompt cache miss. Timing does not make it safe: the error can come even at a natural break, such as the first request after a compaction, which is otherwise a good moment for cache-invalidating changes.

The builder should leave the system prompt and `tools` as they are and send changes in `messages`, where its platform supports that. New instructions go in a mid-conversation system message. A new tool goes in through the add, remove, or turn off tools feature, which is in beta.